**Q: We're weighing three ways to run Claude Managed Agents: directly with Anthropic, on Amazon Bedrock, or self-hosted. Does one price list cover all of them?**

Only the first. At Anthropic's listed rates, Claude Managed Agents is billed on two dimensions: the tokens a session consumes, priced at the model's rates, and session runtime, at $0.08 USD per session-hour while the session's status is `running`.

Amazon Bedrock is an exception. AWS bills Claude Managed Agents usage there, and Anthropic's Managed Agents rates don't apply, so leave them out of your Bedrock estimate.

For self-hosted Claude Managed Agents, pricing comes from your Anthropic account team, so contact them to complete that column of the comparison.